A pre-launch script at a textile mill covers bucket, key and workspace for an internal loom-troubleshooting assistant. A teammate asks if any other switch could block the rollout or leave gaps in the conversation records.

One can: the Compliance API. Enterprise Frontier Safeguards (EFS, in beta) on Claude Platform on AWS relies on it twice. First, turning on EFS turns on Access Transparency, which records Anthropic personnel access to covered data. Access Transparency can't turn on while the Compliance API is off, and Anthropic then refuses the save. Second, requests sent while it's off might have no Transcript, and enabling it later might not supply one.

Open the Claude Console's Compliance page (`platform.claude.com/data-controls/compliance`) in another tab, so the unsaved Data retention page stays open. Confirm the **Compliance API** toggle is on before sending requests, and keep it on.